**Q: How can I tell which CLAUDE.md files Claude Code actually picked up? Also, one of ours has gotten bloated.**

There's a command for each. To confirm what loaded, run this and check the list under **Memory files**:

```text
/context all
```

If you started from `packages/api/` in a monorepo, expect to see `packages/api/CLAUDE.md` and the root `CLAUDE.md`, and nothing from `packages/web/`.

To trim a CLAUDE.md file that is already checked in, run the `/doctor` checkup:

```text
/doctor
```

If the bloated file is a root CLAUDE.md that covers every subsystem, also consider moving area-specific conventions into per-directory CLAUDE.md files.